**Q: Why does my Claude prompt cache get invalidated whenever my agent's tool list changes? I need tools to be discoverable on the fly.**

Tools sit in the cached prefix of a Claude API request, the early part of the context that gets written to the cache. Adding a tool or removing one changes that prefix and invalidates the cache. Anthropic's April 2, 2026 article on agent harness design lists this under the principle "carefully manage tools." For dynamic discovery, where the agent finds tools as it needs them, Anthropic recommends tool search, which appends without breaking the cache.